# Undo and redo: a repair pattern in Enterprise Frontier Safeguards

Several setup problems in Enterprise Frontier Safeguards (EFS) on Claude Platform involve a record tied to a customer's user profile. For a platform that offers EFS to its customers, the repair is often to remove that record and create it again, each time under conditions.

| Record | Symptom | Repair | Condition |
| --- | --- | --- | --- |
| Bucket registration | Activation is refused after the platform deleted the customer's user profile | Delete the registration and register the bucket again | Use the current user profile and a new bucket name, then pass the new file and commands from **Finish setup** to the customer |
| External key | `key_profile_mismatch` when attaching the customer's key | Delete the external key and add the customer's key again | Its `user_profile_id` is wrong or missing, and no workspace uses the key |
| Eligibility mark | `storage` stays `inactive`, and the status can stay `pending` | Remove the mark and mark again, as part of the full move to EFS | The mark was made under only the zero data retention (ZDR) terms, and the account team has confirmed first, because the move ends the customer's ZDR |

The key's field name varies by SDK: `userProfileId` in Java, `userProfileID` in PHP, and `UserProfileID` in C# and Go.

Two problems go to Anthropic instead. When a feature covered by the customer's approval stays `inactive` for a reason other than a ZDR-era mark, ask the Anthropic account team, or the Anthropic sales team if the platform has none. When registering a customer's bucket with their user profile ID returns `grant_required`, contact the account team, and don't repeat the registration with the ID left out.